**Account binding of thinking blocks in Claude Opus 5.6**

Account binding limits where a Claude Opus 5.6 thinking block can be used: the account that generated it, or an account linked to that one. Sent from any other account, the block is dropped by the API. On the Claude API, "account" here means an organization. Blocks from Claude Opus 5.5 have no such tie. With more than one account in use, keep each conversation in the account where it began.